How development happens, what agents accomplish and how business outcomes are affected are the three themes Anthropic used to group its predictions about AI coding agents for 2026. Changes to the first are called foundation trends, expansions of the second are capability trends, and effects on the third are impact trends. Together, these three categories hold the eight predicted trends in Anthropic's 2026 Agentic Coding Trends Report.